# Troubleshooting: approvals and tool lists in the TypeScript computer toolset

These entries cover `computer_toolset_20260801`, the beta desktop-control toolset in the Anthropic TypeScript SDK, used through a subclass of `BetaAbstractComputerToolset20260801`. The `confirm` option is the callback that approves or refuses calls, and `configs` turns individual tools off.

**The toolset can't be constructed without `confirm`.**
At least one of `type`, `key` or `hold_key` is enabled, and the constructor requires a `confirm` in that case. Supply one. Disabling all three lifts the requirement, but read the next two entries before choosing that route.

**Clicks run and nobody is prompted.**
Check whether `confirm` was passed. With no callback the toolset has nothing to ask, so every call proceeds, clicks included.

**Keys are pressed although the keyboard tools are off.**
A configuration like this one does not shut out the keyboard:

```ts
configs: {
  type: { enabled: false },
  key: { enabled: false },
  hold_key: { enabled: false },
}
```

Clicks, scrolls and drags have a `text` field that is still delivered to your driver, and any key can be pressed through it. Add a `confirm` that asks about those calls, detecting them with `'text' in ctx.input && !!ctx.input.text`, where `ctx` is the callback's argument.

**The model calls tools that the driver never implemented.**
Look for an override of `execute`, the hook that handles every call. Its presence makes the SDK treat all tools as served, so all of them are offered to the model. List the unserved ones in `configs` with `enabled: false`.